Noor leads an engineering group at an organization that has a HIPAA-ready Claude Enterprise plan. Her developers want to use Claude from their terminals, and one of them reasons that anything included in the seat must fall under the same terms as the rest of the plan.

That reasoning is wrong in this case. The tool they want is Claude Code, the command line tool that gives access to Claude models in the terminal. On a HIPAA-ready Enterprise plan, Claude Code is included in the seat, so the developers have access to it. However, Claude Code is not covered under the HIPAA-ready offering.

Noor should tell her team both parts: the seat includes Claude Code, and the HIPAA-ready coverage does not extend to it.